**We're embedding Zoom Virtual Agent in our Android and iOS apps, and I'm the one connecting the web side to native code. What gets injected, when, and which callbacks do I need to hook up?**

Inject `window.zoomCampaignSdk.native`, and do it on readiness. That instruction comes from the native bridge (Android/iOS) step of the Virtual Agent 5-Minute Runbook, which ships with the partner-built Zoom plugin in Anthropic's anthropics/knowledge-work-plugins repository. In the runbook's lifecycle step, readiness means waiting for `zoomCampaignSdk:ready` or `waitForReady()`.

The runbook then lists three callbacks to wire: `exitHandler`, `commonHandler` and `support_handoff`. The instruction is written once and covers both Android and iOS.